Scrolling through autocomplete in her editor, a developer of a museum-ticket kiosk sees a Go response struct with normal-looking properties plus a few fields whose names start with `Of`. She wonders whether they can be ignored.

They matter when the Claude API value isn't an object. In the Anthropic Go SDK, a response union (a value with several possible shapes) is a flattened struct that lists all fields from its object variants. If the union also contains primitive values, those get fields of their own in the same struct, next to the object properties. Such fields are prefixed with `Of` and carry the struct tag `json:"...,inline"`, so she reads a primitive value from there.

Request unions use the prefix differently: there, each variant has an `Of` field, and only one can be non-zero.